**How one prompt yielded four tailored analyses**

Job security, the skills gap and strategic direction were the three priorities in an analysis written for employees, while the one for suppliers addressed capacity constraints, price pressures and technology transitions. Both came from the same prompt, and each tracked the concerns given in its own input, ranking impacts by priority and recommending actions. These results are the sample output of the parallelization workflow, which runs independent LLM calls concurrently, in the Claude Cookbook notebook "Basic workflows" from December 19, 2024, a demonstration and not production code.